**One signal for the "out of credit" banner**

A bookkeeping app for freelancers lets an agent categorize a year of receipts. Today the interface guesses that credit is gone whenever the agent stays silent for a minute, and the guess is often wrong.

Claude Managed Agents announces the state directly. When a session with a budget reaches its spending cap, three events arrive on the stream, and the last is `session.status_idle` with `stop_reason: budget_reached`. That event should switch the banner on. A `session.usage` event, holding cumulative usage and tracked list cost, always comes immediately before it, so the app can keep the latest `session.usage` and print its cost in the banner.

One exception matters in sessions with several threads. If one thread is paused at the cap while another waits on a tool ask, the session-level `stop_reason` is `requires_action` instead.